A solo founder named Tomás has just installed Anthropic's product-management plugin, from the knowledge-work-plugins repository, and wonders whether it is any use before he links it to other software. His plans live in a notebook and a few loose documents.

He can start now. The plugin's README says, "Connect your project management and communication tools for the best experience. Without them, provide context manually." Linking tools is the recommended setup, but the fallback is for the user to supply the background directly. The README's `/synthesize-research` example shows what that looks like: Claude offers to take pasted interview notes or uploaded files, or to pull from connected sources.

So Tomás types or pastes his context into the conversation for now. If he later adopts a project tracker or a team chat tool, connecting them is what the README advises for the best results.